**Question:** I run Claude Code with `-p` in scripts, and I'm wondering what happens when the connection drops halfway through a response. Does the whole run just die with an error?

**Answer:** Not since Claude Code 2.1.246. That release improved non-interactive sessions so that they automatically continue a response that was cut off mid-stream, instead of ending with an error. Three causes are covered: a server error, a connection loss, or a stall.

The change applies to non-interactive sessions, which include `-p` runs like yours, SDK sessions and cloud sessions. On versions before 2.1.246, the same interruption ended the session with an error.